**A failed gateway check in Claude Tag doesn't identify the cause**

An unreachable gateway, a gateway that accepts a token whose subject is outside your organization, and a gateway that refuses the token for your **Control subject** all look the same in Claude Tag's console. You can't tell from the wording which of the two test requests failed, so you have to work through the causes yourself. A new address isn't registered after such a failure. In each case the **Connect a gateway** dialog, under Federated agent access, shows the text that begins "The check didn't pass."